An invoice-reconciliation tool gives each overnight job a spending cap. One job stopped halfway through a large batch because it hit that cap, and the developer is about to start over in a fresh session.

Restarting is unnecessary. In Claude Managed Agents (beta, header `managed-agents-2026-04-01`), a session that was created with a budget accepts two kinds of budget update. The first replaces the cap with a new `max_list_cost`, the ceiling on the session's list cost. The second removes the cap by passing `"budget": null`.

Either update automatically resumes the work that paused when the session reached its cap. To let the batch finish under a limit, the developer sets a new `max_list_cost` that is strictly greater than the list cost already consumed. Removing the budget also resumes the job, but that step can't be reversed on this session.